Q: What is Serval? I saw the name on Claude Marketplace.

A: Serval is a service management platform that its listing on Claude Marketplace describes as AI-native and powered by Claude. Its purpose is to resolve employee requests automatically, using AI agents built for IT teams and enterprise service teams. In practice that means an employee asks for something, such as access to a system or a password reset, and an agent handles it. Admins build the underlying workflows with Catalyst, Serval's AI agent powered by Claude, and a help desk agent then carries out requests in Slack or Microsoft Teams. The listing's tagline is "AI-Native Service Management | Powered by Claude."